# Briefing: Backlog Work and Sprint Planning with Craft.io in Claude

**Subject.** This briefing covers how the Craft.io integration for Claude handles a product team's backlog and its delivery plans. Craft.io is a product management platform, and Claude reaches it through the Craft.io MCP (Model Context Protocol) server.

**What the listing claims.** The Craft.io entry in the Claude marketplace says the server enables Claude to query and manage backlog items, to prioritize work across workspaces and portfolios, and to draft PRDs (product requirements documents) grounded in real customer evidence. It adds that users do all of this without leaving their AI workflow.

**Backlog management.** Under this capability, work items are created, updated and prioritized. The scope is all of the user's workspaces, and it takes in statuses, priorities, sprints, labels and custom fields.

**Execution planning.** A separate capability deals with plans. It has three parts: building data-driven roadmaps, planning sprints against team capacity, and mapping dependencies between items.

**Tools for work items.** The server's tools in this area include the following:

- `list_items`
- `get_item`
- `create_item`
- `bulk_create_items`
- `bulk_update_items`
- `add_item_comment`
- `delete_item`

**Point to note.** Backlog management is defined to include creating and updating items as well as ranking them, and the tool names follow suit. Alongside `get_item` and `list_items`, the set carries names for creating, commenting on, bulk updating and deleting items.